Browser automation was the first idea at a dog-walking marketplace: record the clicks that register an AWS KMS key in the Claude Console and link it to a workspace, then replay them from a script. The recording covers five steps and several dialog boxes.

Claude Platform has a direct route. The feature being configured is customer-managed encryption keys (CMEK), which encrypt a workspace's data under a key held in your own AWS KMS. To script adding the key and attaching it to a workspace, use the Admin API in place of the Console.

Scripting doesn't make the attachment reversible. Once a key is attached, it can't be removed from the workspace or replaced, so confirm the workspace and the key ARN before the script runs. Should the key ever be deleted, Anthropic can't recover the data it protects.